# Approve Review or `/approve` Comment? Two Ways to Satisfy Agent Approval Check

Agent Approval Check, a GitHub Action in anthropics/claude-code-action, accepts two kinds of human approval on pull requests with agent-authored commits.

| | GitHub Approve review | `/approve <sha>` comment |
| --- | --- | --- |
| Form | Normal review in GitHub | Comment with the current head commit, 12–40 hex characters |
| Open to the PR author | No, GitHub's UI prevents it | Yes, as one approval |
| Write access needed | Yes | Yes |
| Starts a run | No | Yes |

The comment path lets an author vouch for commits that an agent pushed on their behalf. It grants no shortcut: the author passes the same write-access verification as everyone else, so a fork-PR author without write access can't self-count, and the remaining approvals must come from other reviewers who have it.

Reviews don't start runs because of where GitHub reads the workflow file. Under `pull_request_target` and `issue_comment` it comes from the base or default branch, beyond the PR's reach, provided `.github/workflows/` is protected by branch protection or CODEOWNERS. Someone who can push workflow changes to the default branch can spoof any required check. Under `pull_request_review` the file runs from the merge ref, so the example workflow omits that event. An approving review still counts and is picked up on the next push or `/approve`.

Pushes matter as well. The action re-evaluates on each one, and since the head SHA changes, older `/approve` comments are flagged stale. For native reviews, the setup relies on GitHub's branch protection, which the action complements and does not replace. After copying `examples/agent-approval-check.yml` into `.github/workflows/` and making `agent-approval-check` a required status check, also require at least 1 approving review from someone with write access and turn on "Dismiss stale pull request approvals when new commits are pushed".